Claude Skills keep token costs low through progressive disclosure, a loading model that brings content into context in stages. At first Claude sees only the metadata in the YAML frontmatter of a Skill's SKILL.md file, meaning its name and description. The full contents, helper scripts and resources included, load only once the Skill is relevant. As a result, you pay only for what you use.